**Isn't `/reload-plugins` a terminal-only command? I mostly use Claude Code in the desktop app and through the Agent SDK.**

It isn't limited to the terminal from Claude Code v2.1.260 onward. On that version or later, `/reload-plugins` also works in sessions that have no interactive terminal, including the desktop app, the Agent SDK and non-interactive mode with `-p`. The condition is that you type the command into the session directly.

One limit applies in those sessions: the reload picks up everything except changes to plugin MCP servers. So if the plugin you enabled or disabled provides an MCP server, running `/reload-plugins` there applies the rest of the change but not the server part.